**How to set up the `privacy-legal` plugin: what setup decides and what it leaves open**

Setup for the Privacy Counsel Plugin (`privacy-legal`) in Anthropic's claude-for-legal repository is an interview, started with this command:

```
/privacy-legal:cold-start-interview
```

Have your public privacy policy URL, your standard data processing agreement (DPA) and one reference privacy impact assessment (PIA) ready. The resulting configuration is stored at `~/.claude/plugins/config/claude-for-legal/privacy-legal/CLAUDE.md`.

**Step 1: Supply a seed PIA.** The seed PIA is an existing assessment you are happy with, and the plugin takes the format of the PIAs it generates from that document. Skipping it does not stop PIA generation, but the plugin falls back on a generic structure. To correct this afterwards, run the setup command again and provide a reference PIA.

**Step 2: Configure an outputs folder.** The `policy-monitor` skill has a sweep that looks for drift between policy and practice, and the sweep cannot work until an outputs folder is configured. The folder is set during setup. If you have none, the skill is still partly usable, because its direct-query mode does not depend on the folder.

**Step 3: Review DPAs with a single command.** There is no separate skill to pick for each type of agreement, since `dpa-review` handles customer DPAs and vendor DPAs alike. For a customer DPA, run:

```
/privacy-legal:dpa-review customer-dpa.pdf
```

The direction of the review is auto-detected, or it can be asked about. The output gives a term-by-term comparison against your playbook, proposed redlines and a policy consistency check, all as a draft that a lawyer reviews, verifies and decides on.